# Configuration sheet: filling in client settings for signing in with Claude

Use this sheet when an authentication library asks for provider settings and the provider is signing in with Claude, a beta feature of Claude Platform. Values can change during the beta. They come from the discovery document, the service's published configuration, which this Python code loads:

```python
import json
from urllib.request import urlopen

url = "https://identity.anthropic.com/users/.well-known/openid-configuration"
with urlopen(url) as response:
    config = json.load(response)
```

| Setting | Value |
| --- | --- |
| Issuer | `https://identity.anthropic.com/users` |
| Authorization endpoint | `https://auth.claude.com/oauth/authorize` |
| Pushed authorization request endpoint | `https://auth.claude.com/v1/oauth/par` |
| Token endpoint | `https://auth.claude.com/v1/oauth/token` |
| Signing keys | `https://identity.anthropic.com/users/jwks.json` |
| Response type and mode | `code` and `query` |
| Grant types | `authorization_code`, `refresh_token` |
| Code challenge method | `S256` |
| Token endpoint authentication | `private_key_jwt`, `client_secret_post`, or `none` |

The issuer and the keys live on `identity.anthropic.com`, while the three endpoints live on `auth.claude.com`. Have the library fetch keys from `config["jwks_uri"]` instead of storing them as constants. The document also reports `authorization_response_iss_parameter_supported` as `true`.

If the library asks for a signing algorithm for token endpoint authentication, choose from `token_endpoint_auth_signing_alg_values_supported`: `ES256`, `ES384`, `ES512`, `ML-DSA-44`, `ML-DSA-65`, `ML-DSA-87`, `PS256`, `PS384`, `PS512`, `RS256`, `RS384`, or `RS512`.

Settings beyond this sheet may come from the general OAuth endpoints and parameters, which cover what sign-in has in common with Linked billing: endpoints, client authentication, token requests, lifetimes, and redirect URI rules. When a general rule and a sign-in rule disagree, a sign-in request follows the sign-in rule.